The self-serve IP allowlist in Claude Enterprise lets admins set up and manage their organization's IP allowlist themselves, without going through Anthropic. An IP allowlist limits access to most Claude products to the IP addresses the organization approves. Anthropic announced the self-serve version on November 5, 2026, with the feature in beta at that time.